A language-tutoring app on Claude Managed Agents gave a learner an odd answer, and the developer wants to read what went into that exchange and what came out.

OpenTelemetry tracing with the Full content mode puts prompts and responses on spans; the default Metadata only mode doesn't. With Full content, the `anthropic.session.turn` span for an agent turn is the place to look:

- `gen_ai.input.messages` holds the input: the application's messages and tool results, `system.message` events, and messages from other threads.
- `gen_ai.output.messages` holds the output: the agent's messages, tool uses, and tool results.
- `gen_ai.system_instructions` holds the system prompt, on a thread's first turn span.

If the odd answer came late in the lesson, she reads that turn's input and output, then goes back to the first turn span of the same thread for the system prompt.